**Trying an effort level once or keeping it in Claude Code**

To try `low`, `medium`, `high` or `xhigh` effort without changing your default, confirm the choice with `s` in the `/model` picker or `/effort` slider of an interactive session on your machine. This key needs Claude Code v2.1.257 or later. To keep the level, press `Enter` instead, or type it directly:

```text
/effort high
```

A kept level belongs to one model and doesn't replace what other models have saved, because Claude Code records it per model in user settings under `modelSettings`.